**Q: If the customer asked for longer payment terms and we said no, nothing on the quote changed. So there's nothing for Claude to log, correct?**

A: There is something to log. The `quote-build` skill in Anthropic's Claude for Manufacturing plugin tells Claude to record declined concessions in the change record, the per-revision log on a quote, alongside the things that did change. One of the record's entries is specifically for what was asked about and did not change. The skill's example is a customer who asked for 60-day terms and did not get them. That customer, it says, will ask again on the next order, and the estimator should walk in knowing that the request was made before and turned down.